When an MCP tunnel's token is invalidated, its hostname is retired for good, and all of its non-archived certificates become archived together, those are the effects of archiving the tunnel. They happen in a single operation, the hostname is never re-allocated afterwards, and nothing reverses the archival. In the Claude Admin API the call responsible is `POST /v1/organizations/tunnels/{tunnel_id}/archive`, known as Archive Tunnel, a beta endpoint that is deprecated in favor of `/v1/tunnels` on the Claude API.